# Design note: what the Enterprise Admin Console doesn't inherit

When Claude Desktop moves to the Enterprise Admin Console, the console's configuration takes the place of the managed profile's. An administrator therefore has to set every setting the organization relies on in the console. The usual route is to import the current configuration file and then move settings that differ between groups into permission policies. Three areas deserve an explicit decision before users sign in.

**Whether earlier work migrates.** The **Automatically import earlier third-party sessions** switch controls this. It is on the **Capabilities** page of **Organization settings > Desktop 3P**, under **Claude.ai data import**. Turning it on migrates users' work, and turning it off skips the migration. Its default follows the inference provider that the console gives the user: off for Claude Platform on AWS, Claude Models on Google Cloud (Anthropic managed), and Microsoft Foundry, and on for any other provider. An imported file can also change the switch in either direction, so verify it after clicking **Replace configuration**.

**Whether telemetry stays off.** A fleet on a bootstrap server has essential and non-essential telemetry off by default, while the console has both on. Keeping them off takes two switches on the **Telemetry & updates** page: **Block essential telemetry** and **Block nonessential telemetry**.

**Which app version performs the migration.** Devices should run Claude Desktop 5.11492.0 or later first. An earlier release migrates a smaller set of items, and a subsequent update brings back few or none of the ones it left out.